**The Libraries permission and failed plugin scans**

**Libraries** management in a custom role lets a member allow, in claude.ai, a plugin version whose content scan failed. Organization owners can do the same. Afterward the Claude Enterprise Plugins API can report that version's `content_scan` as `completed` with `warn`, carrying the `reason` from the failed scan. The response has no marker for the allowance. A client that reads `warn` therefore cannot tell a real warning from a failure that someone allowed.